`MAX_KEY_AGE_SECONDS`, defined in `gateway/constants.py` of the Claude Tag gateway sample, is the key age limit. An issuer's fetched signing keys are trusted for at most one hour after the last successful fetch. Past that point the gateway answers 503 for that issuer's tokens until a fetch succeeds, which means an issuer outage cannot keep a withdrawn key accepted indefinitely. Fetching happens only when a request arrives. A gateway that has been idle for longer than the limit therefore refetches on its next request and returns 503 if the fetch fails.